A week spent collecting answers from Legal and Finance will outlast the link that a vendor sent at the start, since that link is good for roughly one hour. The fix is to ask the vendor for a fresh one once everything is in hand. Before opening it, a company with several Claude organizations decides which one applies, because it applies only once, for the entire company. The link in question opens the Verification Portal, where Anthropic takes applications for Enterprise Frontier Safeguards (EFS, in beta).